`ToolCall` is the union type that the Claude Managed Agents (beta) reference custom tool loop defines in TypeScript for the values of its `calls` map:

```typescript
type ToolCall =
  | Anthropic.Beta.Sessions.BetaManagedAgentsAgentCustomToolUseEvent
  | Anthropic.Beta.Sessions.BetaManagedAgentsAgentToolUseEvent
  | Anthropic.Beta.Sessions.BetaManagedAgentsAgentMCPToolUseEvent;

const calls = new Map<string, ToolCall>();
```

The members correspond to `agent.custom_tool_use`, `agent.tool_use` and `agent.mcp_tool_use` events, all stored in that single map. From a stored call the loop reads `id`, `type`, `name`, `input`, `evaluated_permission` and `session_thread_id`.